For a film festival's screening tool, a developer defined `reviewer-1` through `reviewer-6`, six identical agents, so that six submissions could each get their own reviewer. Every prompt tweak now has to be pasted six times.

The duplicates aren't needed in Claude Managed Agents (beta, header `managed-agents-2026-04-01`). In a multiagent session, the primary thread's agent can call multiple copies of a single subagent. Each copy works in its own session thread, so several threads end up associated with one `agent`. One reviewer definition covers all six films.

Two consequences matter for the code. An agent's name no longer identifies a single thread, so the tool should track `thread.id` for each submission. The copies are also child threads, and a session can have at most 25 of those at a time, with idle ones counting until they are archived.